# Worked Example: Reading the `pollForToken` Function for Zoom's Device Flow

In Zoom's device flow, a device that holds a device code repeatedly asks the token endpoint whether the user has approved the app. The zoom-oauth skill in the partner-built Zoom plugin (anthropics/knowledge-work-plugins) shows this loop in JavaScript:

```javascript
async function pollForToken(deviceCode, interval) {
  while (true) {
    await sleep(interval * 1000);
    
    try {
      const response = await axios.post(
        `https://zoom.us/oauth/token?grant_type=urn:ietf:params:oauth:grant-type:device_code&device_code=${deviceCode}`,
        null,
        { headers: { 'Authorization': `Basic ${credentials}` } }
      );
      return response.data; // Success - got tokens
    } catch (error) {
      const err = error.response?.data?.error;
      if (err === 'authorization_pending') continue;
      if (err === 'slow_down') { interval += 5; continue; }
      throw error; // expired_token or access_denied
    }
  }
}
```

Suppose the function is called with the interval of 5 seconds that Zoom returned.

1. It sleeps 5 × 1000 milliseconds, then posts with axios using Basic client credentials. The user has not approved yet, so `error.response?.data?.error` is `authorization_pending` and the loop continues.
2. A later post returns `slow_down`, meaning the polling is too fast. The interval rises from 5 to 10, and the following sleep lasts 10 seconds.
3. The user authorizes. The post succeeds and the function returns `response.data`, which holds an access token and a refresh token.

Any other error is thrown to the caller, and the skill prescribes different responses for the two named in the code comment. On `expired_token`, the device code has passed its 15-minute life and the app starts again by requesting a new device code. On `access_denied`, the user refused authorization, so the app handles the denial without retrying.